Firecrawl's support team felt the cost of private AI sessions most in the period before the company adopted Claude Tag, Anthropic's agent for team channels. A single customer question can need code knowledge, account context and product history, often pulling several people in. Each time, an engineer had to stop and reconstruct the problem before work on an answer could start. Support's own requests for better internal tools added one more handoff before a customer got an answer, according to Anthropic's case study.